A hobbyist indexing old forum posts ranks results by counting how often a search word appears. Very long posts win almost every time, as do posts that repeat one word over and over, and he suspects a standard method already handles this.

BM25 is that method, and the Claude Cookbook contextual retrieval guide (published September 13, 2024) uses it for the keyword half of its hybrid search. It is a probabilistic ranking function for keyword relevance. It improves on TF-IDF by accounting for two factors that match his symptoms: document length and term saturation.

Production search engines use BM25 widely, Elasticsearch among them, so he does not need to write it himself. The guide's Python code selects it in the Elasticsearch index settings:

```python
"similarity": {"default": {"type": "BM25"}},
```

BM25 lacks semantic understanding, which is why the guide pairs it with embedding-based semantic search.